Every Floot project comes with five built-in services, according to Floot's Claude marketplace listing: a database, user sign-in, file storage, email and push notifications. The listing says that because these are included, the user doesn't need to set up any servers. Floot is a plugin through which Claude writes an app's code and puts the app online.